**Q: I do research on crypto markets and I'm not much of a programmer. Am I right that the CoinDesk connector in the Claude marketplace is meant for people like me, asking in ordinary language?**

Yes. The CoinDesk Data & Indices Connector names three audiences in its Claude marketplace listing: traders, analysts and researchers. It is described as built for people in those roles "who need comprehensive, cross-market digital asset intelligence through natural language". Researchers are on that list by name, and natural language is the stated way of reaching the data. The markets behind the word "cross-market" can be seen in what the listing says the connector covers, which includes spot prices, futures, options, and regulated indices and benchmarks.